**`createMcpExpressApp()` in the MCP TypeScript SDK**

`createMcpExpressApp()` returns a ready-made Express app with JSON parsing and localhost protection built in. It is imported from `@modelcontextprotocol/sdk/server/express.js` in the MCP TypeScript SDK, which works from JavaScript too. Because the SDK itself depends on Express, a developer building an MCP server for Claude does not install a web framework separately. Anthropic's MCP server quickstart, verified with `@modelcontextprotocol/sdk@1.30.1`, uses it this way:

```js
import { createMcpExpressApp } from '@modelcontextprotocol/sdk/server/express.js';

const app = createMcpExpressApp();
```